**The retry worked, but in a different directory**

A build engineer, Lars, wraps his `claude -p` resume step in a retry loop. The first attempt fails with:

```text
Error: cannot resume into worktree <path>: ...This session was not started.
```

The second attempt succeeds, and he assumes the problem passed.

It didn't. In non-interactive `-p` runs and the Agent SDK, this error matches the interactive `Did not re-enter` message: Claude Code refused as unsafe the binding between the session and its worktree, a separate git checkout. It clears that binding before exiting, and the error says so. The next resume continues in the current directory without worktree isolation, which is where Lars's retry ran. He should read the refusal in the error before retrying.

Two conditions change this. Before Claude Code v2.1.260, the cleared binding wasn't written, so every retry hit the same error. With transcript writes suppressed, the clear can't be saved either.